When a company wants Claude to produce on-brand documents, follow its particular data analysis workflow, or handle a personal task the same way each time, the goal is repeatable performance on specialized work. Claude supports this with folders that bundle instructions, scripts, and resources, which it loads dynamically. Anthropic calls these folders skills, and using them depends on having code execution turned on.